**Middleware installed, no retry on one endpoint**

One part of an application gets its Claude API refusals retried on a second model, while another part, sharing the same client-side fallback setup, passes refusals straight to users. The thing to compare is which method each part calls. Requests that don't go through the beta Messages methods skip this form of fallback, because those methods are the only ones handled by the client-side middleware.